**Worked example: meetings and records with the Zeeg plugin for Claude**

Consider a person who manages appointments in Zeeg and has added the Zeeg plugin from the Claude marketplace. The plugin lets users work with their Zeeg scheduling, CRM and AI phone agents from Claude, which covers booking and moving meetings, cleaning CRM records, and reviewing and tuning voice agents. This illustration uses two of its skills.

*First request: "Find an open time and move this booking."* Moving a booking and finding a slot are both stated triggers for the booking-operations skill. Working through the Zeeg MCP tools, the skill finds open times and reschedules the meeting.

*Second request: "One person never turned up, and another wants to cancel."* The same skill handles both, since marking no-shows and cancelling meetings are among its listed actions. Booking new meetings and handing meetings over complete its list.

*Third request: "Tidy up the contacts."* The work now shifts to crm-hygiene, the skill that keeps Zeeg's CRM, its store of people and company records, in clean condition. Again by way of the Zeeg MCP tools, it does three things:

- It finds people and companies whose records are duplicates or are incomplete.
- It fills in missing fields from booking and form context.
- It links people to their companies.

The two skills meet at the booking. For booking-operations a booking is the thing to create, move or cancel, while for crm-hygiene booking context is one of two places, alongside forms, from which missing fields are filled.